**Q: I've always assumed a safety assessment committee looks only at serious adverse events from the single trial it's attached to. Is that how the template in Anthropic's clinical-trial-protocol skill describes it?**

A: No, the scope is wider. The protocol template in the clinical-trial-protocol skill (anthropics/healthcare repository) quotes the FDA Draft Guidance "Safety Assessment for IND Safety Reporting," where IND means Investigational New Drug. That draft says the committee should oversee the investigational drug's evolving safety profile by evaluating, at appropriate intervals, the cumulative serious adverse events from all of the trials in the development program. The committee should also evaluate other available important safety information, and the FDA's examples are findings from epidemiological studies and from animal or in vitro testing.